**Q: I'm a member of two Claude organizations. One has "Email updates from Anthropic" on and the other has it off. Do I still get the feature and tips emails through the one that allows them?**

No, the off setting wins. If any organization you belong to as a member has "Email updates from Anthropic" turned off, you stop receiving these emails, regardless of how your other organization has it set. This Enterprise plan setting covers Anthropic's emails about new features, tips, and occasional offers.

You also can't restart them yourself while the setting is off in that organization. Transactional notices such as account, security, and billing emails keep arriving, as do product notifications.